Someone on a Claude Free, Pro or Max plan who has a question about personal data has a dedicated place to look. Anthropic gathers its privacy articles for those three plans under one heading, with 28 articles in total. That heading is Consumers, one collection within the Anthropic Privacy Center at privacy.claude.com.